An engineering manager at a ticketing startup has two piles of work. One holds small chores: a broken date field, some missing tests. The other holds a restructuring of old code and a new feature that will take a long while. He wants to know whether one AI tool suits both piles or only the quick items. According to Anthropic's Claude Code product page, Claude Code can handle routine work like bug fixes and testing, and also larger jobs like refactors and new features that are long-running and asynchronous. A refactor reorganizes existing code, and asynchronous means the job proceeds while he attends to other things. By Anthropic's description, both of his piles fall within what Claude Code can take on.